**Keeping people signed in to a custom connector you build**

Users of a custom connector stay signed in only if its authorization server issues refresh tokens. Anyone building a remote Model Context Protocol (MCP) server for Claude should therefore check the authorization server's metadata, in particular the `scopes_supported` field, which determines whether Claude asks for one specific scope. If that field includes it, Claude requests `offline_access`.